**Q: Our PAC script sends GitHub traffic direct. Do the tools in Claude Desktop's Code sessions respect that, or does everything go through the proxy?**

They can respect it, as of Claude Desktop v6.28899.2 (2026-11-19). That release changed `egressProxyPacUrl`, the managed key for the proxy script, so that tools in local Code sessions could skip the proxy for GitHub hosts that the script answers `DIRECT` for. The key's help names those hosts.

One broader effect deserves a check: if the script answers `DIRECT` for all of the named hosts, every `github.com` subdomain skips the proxy too. The change does not apply on the Claude API, nor in sessions that a Claude apps gateway manages.